The `anthropic-fast-*` response headers on the Claude API let an application track its usage against fast mode rate limits, the limits for requests sent with `speed: "fast"`. To see the limits themselves, open the Rate limits page in the Claude Console at `platform.claude.com/spending/rate-limits`. Fast mode rate limits are separate from standard rate limits.